**Two calls for one beta feature looks redundant. Can I drop `.add_beta(...)` and keep only `.fallbacks(...)` in my Rust request to Claude?**

Keep both, because they do different jobs. In the Claude API Rust SDK (itself in beta), the field setter puts the option on the request, while `.add_beta("<beta-name>")` adds the beta header. Setting a beta field never adds its header for you. For server-side refusal fallbacks, the pair looks like this:

```rust
let params = params
    .add_beta("server-side-fallback-2026-07-01")
    .fallbacks(BetaFallbacksParam::Default);
let message = client.beta().messages().create(params).await?;
```

Here `params` is the `MessageCreateParams` from `anthropic::types::beta::messages`. Other beta features follow the same pattern. Compaction, for example, pairs `.context_management(...)` with `.add_beta("compact-2026-01-12")`.